**Is a small gain real?**

A customs-form helper on the Claude API scores slightly higher after a wording tweak, and the developer is ready to announce a win based on a bold number with the caveat buried in a footnote. Custom results pages for an eval hillclimb (HTML built beyond `report.html`, comparing the variants tried each round) treat noise differently. The interval, or the words "within noise", sits right beside the score it qualifies. Colour and bold are reserved for changes that clear noise. If this tweak's gain doesn't clear noise, it appears in plain type with "within noise" or its interval next to it, and only a change that clears noise gets emphasis.